**Q: My app's service account will send messages through Claude Models on Google Cloud (Anthropic managed). Once it has an IAM role, is the identity side finished?**

Not yet, because the calling identity needs two things. The first is the `roles/claude.user` IAM role, granted on the Google Cloud project. That role covers creating and changing workspace resources, including sending messages and counting tokens:

```bash
gcloud projects add-iam-policy-binding my-project-id \
  --member="serviceAccount:my-app@my-project-id.iam.gserviceaccount.com" \
  --role="roles/claude.user"
```

The second is Application Default Credentials for that same identity. Both requirements apply to whichever identity makes the calls to Claude Models on Google Cloud (Anthropic managed), whether it's a service account like yours or your own Google account during local development.